**Beginner here! I get that a classifier labels what the customer wants. But what happens after the label in a Claude support app? Does everything still go to my one big prompt?**

No, the query moves on to a specialized conversation. Adding an intent classifier to a Claude support chatbot involves creating a decision tree, a branching set of routes. Customer queries go through the classifier first, and the tree then sends each one to the conversation built for that kind of request.

Every specialized conversation has its own set of tools and its own system prompt. In a car insurance bot, one branch might handle quotes with a quote-generating tool, while another handles policy questions under different instructions.

This design suits chatbots with incredibly varied tasks. It also requires an additional call to Claude, and that call can increase latency.